**Ask the platform team: a Java job that runs for hours**

*Our GitHub Actions job uses the Anthropic Java SDK with Workload Identity Federation (WIF) to call the Claude API, and it outlives the Anthropic access token. A colleague suggested a token provider. Will that work?*

Not in Java. Passing the SDK a token provider that calls `ACTIONS_ID_TOKEN_REQUEST_URL` directly, in place of a file path, is an option except in Java. Your job should use the file route.

That route centers on `ANTHROPIC_IDENTITY_TOKEN_FILE`, for example `/tmp/gha-jwt`. Your workflow writes GitHub's identity token, a JSON Web Token (JWT), to that path. A client created without credentials exchanges it on the first request and goes back to the file on every refresh. Whatever the file contains at that moment is what the SDK finds, so a long job must keep it current.

First confirm the permissions, because GitHub issues identity tokens only to jobs that request them:

```yaml
permissions:
  id-token: write
  contents: read
```

Then fetch the JWT before your program starts, using the audience `https://api.anthropic.com`:

```bash
curl -sS -H "Authorization: Bearer $ACTIONS_ID_TOKEN_REQUEST_TOKEN" \
  "$ACTIONS_ID_TOKEN_REQUEST_URL&audience=https://api.anthropic.com" \
  | jq -r .value > "$ANTHROPIC_IDENTITY_TOKEN_FILE"
```

The request endpoint remains valid until the job ends, so the same command yields a fresh token at any point in the run. You have two ways to use that: rerun the fetch step periodically, or wrap the command in a background loop that keeps overwriting the file while your program works.